**Autocomplete and validation while editing Claude Code settings**

Key suggestions and inline checks are available when you edit a Claude Code settings file in an editor with JSON schema support, VS Code and Cursor included. Treat a warning on a newly documented key with caution, since the published schema sometimes trails the latest CLI versions and the key may be perfectly valid. To turn on the editor help, add the `$schema` entry to the file:

```json
"$schema": "https://json.schemastore.org/claude-code-settings.json"
```